**Catalog added, plugin install fails**

Someone with no account on any git host adds your Claude Code marketplace without trouble, then can't install one of its plugins. Look at that plugin's entry. If it names a private `github` repository, Claude Code retrieves it with the same prompt-free `git` used for git-hosted marketplaces, and this person has no access. Reaching the catalog and reaching each entry are separate matters. The account-free ways to deliver the catalog itself are a hosted `marketplace.json` URL and a `directory` marketplace, which needs only read access to a shared path.